A finance graduate on her first research rotation has just received a forecast workbook and is eager to move on to working out what the company is worth. Her mentor asks how she knows the workbook is ready. The initiating-coverage skill in Anthropic's financial-services repository has a checklist for moving from Task 2 (Financial Modeling) to Task 3 (Valuation Analysis):

- Historical financials were extracted (if needed) or provided.
- The Excel file was created and can be opened.
- All six essential tabs exist: Revenue Model, Income Statement, Cash Flow, Balance Sheet, Scenarios and DCF Inputs.
- Historical data for 3-5 years is incorporated.
- Projections run 5 years forward.
- The Bull/Base/Bear scenarios are complete.

The check matters because Task 3 requires the Task 2 model, and the skill warns that starting without it results in incomplete work. Once each item passes, she requests Task 3 separately.